**Filtering Compliance API activities by type**

The activity feed of the Claude API's Compliance API covers over 700 activity types, each with additional fields described in the response `data` schema. A client interested in only some of them can name those types in its request to `GET /v1/compliance/activities`. The filter is optional, takes an array, and may not appear in the same request as `exclude_activity_types[]`. Its name is `activity_types[]`.

```
GET /v1/compliance/activities?activity_types[]=account_deleted
```